`text_stream` is where streamed text is read after a Text Completions call is ported to the `anthropic` Python SDK 1.x. It belongs to the stream opened with `client.messages.stream(...)`. Together they replace the 0.x approach of passing `stream=True` to `client.completions.create()`, a method that 1.x removes along with the rest of Text Completions.

```python
# 0.x: client.completions.create(..., stream=True)
# 1.x: client.messages.stream(...), reading from its text_stream
```

Non-streaming completions calls are ported to `client.messages.create()` instead.